**How should I record the outcome of each individual test in a Claude API latency search? Pass/fail?**

Two labels are too few. A measured latency search, which weighs many speed changes on your eval, gives every change measured alone one of three statuses: "kept", "can't tell" or "dropped". Each status comes with a one-line reason. "Kept" means the change did its job on this workload. "Can't tell" covers quality within the noise of the bar or seconds within the noise. "Dropped" means it failed the quality bar or the limit on the second wait by more than the noise, or made what it targets measurably worse. Plain pass/fail has no place for the middle group.